**Q: When debugging a Zoom REST call, what exactly do I look at to rule out auth problems and throttling?**

The troubleshooting checklist in the partner-built Zoom plugin (anthropics/knowledge-work-plugins) defines both checks briefly. Verifying authentication means confirming two things: the token is valid, and the scopes are present. Checking rate limits means monitoring the `X-RateLimit-Remaining` response header. These are steps four and five of its seven-step list. The plugin's common-errors reference reads the header in JavaScript like this, along with `X-RateLimit-Type`:

```javascript
const remaining = response.headers.get('X-RateLimit-Remaining');
const type = response.headers.get('X-RateLimit-Type');

console.log(`Rate limit remaining: ${remaining} (${type})`);
```

A valid token alone doesn't complete the authentication check, since the reference lists missing scopes as a separate cause of failure under Zoom error code 4700.